Ongoing verification of Anthropic's Access Transparency transparency log (beta) depends on each pass building on the previous one. A pass must confirm that the newest signed checkpoint has a valid signature and the right origin, and that the log only grew since the saved checkpoint. It must also read events from the Activity Feed, rebuild each event's log leaf, check an inclusion proof against it, and compare already verified events with earlier records. The new checkpoint and progress are then saved in the file given by `--state`. The `run` command of `axt-verify` does all of this.